Some email addresses on a print shop owner's new prospect list were confirmed, while others were worked out rather than verified. He asks whether they can all go out together to save time.

The grow-pipeline skill in Anthropic's small-business plugin tells Claude to keep them apart. An inferred contact is one whose details, such as the email address, were inferred rather than verified. Claude flags these contacts, has the owner approve them as their own group, separately from verified ones, and never sends to inferred addresses in the same batch as verified ones.

The skill's reason is that bounces at volume damage the owner's sending domain for months, and that damage reaches the mail sent to real customers. The print shop owner therefore gives one approval for the verified batch and makes a separate decision about the inferred group.